Telling an AI agent "Don't do this" is different from prohibiting the action through permissions, and Anthropic says organizations need the second, enforced granularly. The rules also have to be written and specific: "help with customer service" sets no clear boundary, whereas permission to read customer records, summarize information and draft responses does. The "Zero Trust for AI Agents" guide presents this as documenting an agent's approved and prohibited actions.